Panther is a security monitoring platform for the cloud. It launched AI capabilities powered by Claude in Amazon Bedrock, and the integration lets security teams apply Claude's reasoning directly to their detection and response workflows. Anthropic's customer case study lists Panther as a small company in the cybersecurity industry, located in North America, with the Claude Platform as its product and AWS as its partner.